Deleting a user profile is recorded in the Compliance API's activity feed, which you read with `GET /v1/compliance/activities`. To learn which profile was removed, look at the tagged ID in the activity's `user_profile_id` field. The type of this activity is `platform_user_profile_deleted`, and its object in the response `data` array is named `PlatformUserProfileDeleted`.